# Design note: an issue-to-PR agent on Claude Managed Agents

**Goal.** The agent reads a Linear issue, changes code in a GitHub repo and opens a pull request.

**Repo and files.** A `github_repository` resource puts the repo on disk. It takes the URL and, optionally, `mount_path` and `checkout`. Its token is provided at session setup. A style guide kept outside the repo is uploaded with the Files API and mounted as `{type: "file", file_id, mount_path}`, which is read-only.

**Built-in tools.** The prebuilt toolset `agent_toolset_20260401` consists of `bash`, `read`, `write`, `edit`, `glob`, `grep`, `web_fetch` and `web_search`. This job uses the first six, and both web tools are explicitly set to `enabled: false`.

**Third-party services.** MCP servers connect the agent to outside services such as GitHub, Linear and Slack. This design uses two. Linear MCP supplies the issue and requires a Linear API token. GitHub MCP is needed because the repo mount is filesystem-only: the agent edits in the mount, pushes a branch with `bash`, and opens the PR with the MCP `create_pull_request` tool. Each server's credential is noted now and collected at session setup.

**Approvals.** `always_ask` is the permission policy for tools that a person must review before they run. The `mcp_toolset` defaults to it, and the design leaves that default alone, so someone reviews the Linear and GitHub calls first.

**Rejected option: custom tools.** A custom tool is defined by a name, a description and an input schema, and the developer writes the handler code. It is meant for calls that the developer's own app must answer, and this job has none.